**How to create an `anthropic_beta_organization_webhook` and obtain its signing secret**

These steps use the Anthropic Terraform provider (`anthropics/anthropic`) to set up an organization-wide webhook endpoint, which receives signed requests for the events it subscribes to.

**1. Write the resource.** Supply both required arguments. `enabled_events` is a Set of String naming the event types to deliver, and it must contain at least one. `url` is a String marked Sensitive, and it holds the HTTPS address that deliveries go to. The provider's documented example subscribes to two events and uses a placeholder URL and a sample name:

```terraform
resource "anthropic_beta_organization_webhook" "example_beta_organization_webhook" {
  enabled_events = [
    "user_profile.enforcement_action_opened",
    "user_profile.enforcement_action_resolved",
  ]
  url  = "https://example.com/anthropic-webhooks"
  name = "Enforcement actions"
}
```

Swap the placeholder for your own HTTPS URL.

**2. Apply the configuration.** The endpoint now exists, but you do not yet hold its signing secret. The secret is not an attribute of the resource, so Terraform does not store it.

**3. Regenerate the secret with the API.** Put the resource's `id` in place of `{webhook_endpoint_id}`:

```
POST /v1/organizations/webhooks/{webhook_endpoint_id}/regenerate_signing_secret
```

**4. Store the value that the call returns.** The receiver needs it in order to verify deliveries.

Be aware of the gap between step 2 and step 4. Deliveries can begin as soon as the endpoint is created, and the receiver has no way to verify them until the secret has been regenerated and stored.